It is Lena's first week as a junior developer, and a teammate has just helped her install an add-on that links Claude to the team's code history and ticket tracker. She stares at the empty prompt box, unsure what to type.

The add-on is the GitKraken plugin. Once it is installed, using it means asking Claude questions about repositories and project management data. Its marketplace listing offers five example prompts:

- "Show me issues assigned to me"
- "Show me pull requests in progress"
- "Who last modified this file?"
- "Summarize recent commits on the main branch"
- "What's the status of my open pull requests across all repos?"

Lena could start with the first to find her tasks and try the fourth to catch up on recent work. These questions suit the plugin because it connects Claude to real commits, branches, pull requests and issues.